**Q: I write hooks for Claude Code and want one to run when a turn dies because of something like rate limiting. Which event should I use?**

Use `StopFailure`, a hook event that arrived in Claude Code 2.1.78. It fires at the point where the turn ends due to an API error. The changelog names a rate limit and an authentication failure as examples and leaves the list open with "etc.", so the event is tied to API errors generally and is not limited to those two cases. A hook registered for `StopFailure` is the place for whatever you want to happen after such a failed turn.